An amateur astronomy club's chat app answers questions like "When does Jupiter rise tonight?" The volunteer developer gave Claude a rise-time function through the Messages API, but the reply contains a structured request where a finished answer was expected. The developer wants to write the handling by hand in order to log every call in the club's own format.

That structured request is a `tool_use` block, which is how a tool call from Claude reaches the developer's code. Handling tool calls has two core steps: parse the `tool_use` block, then format the function's output as a `tool_result` response for Claude. Failures are handled with `is_error`.

Custom logging is one of the cases for this manual loop, along with human-in-the-loop approval and conditional execution. Without such needs, the SDK tool runner (beta, all models) takes over tool calls, tool results and conversation management.